**Turning a Claude 5-series name into an Agent Platform ID**

To call a 5-series Opus, Sonnet or Haiku model on Claude Models on Google Cloud (Google managed), use the undated ID for that version.

| Model | ID |
| --- | --- |
| Claude Opus 5.6 | `claude-opus-5-6` |
| Claude Opus 5.5 | `claude-opus-5-5` |
| Claude Opus 5 | `claude-opus-5` |
| Claude Sonnet 5.6 | `claude-sonnet-5-6` |
| Claude Sonnet 5.5 | `claude-sonnet-5-5` |
| Claude Sonnet 5 | `claude-sonnet-5` |
| Claude Haiku 5.5 | `claude-haiku-5-5` |

No `@` date follows any of them.